**Code review: a vault archive script for Claude Platform on AWS**

A team that works on Claude Platform on AWS submitted this command to archive a vault, the object that stores credentials for agents during sessions:

```bash
curl https://api.anthropic.com/v1/vaults/$VAULT_ID/archive \
    -X POST \
    -H "Authorization: Bearer $ANTHROPIC_API_KEY"
```

**Method and path.** These are correct. Archive a Vault, a beta endpoint, is a POST to `/v1/vaults/{vault_id}/archive`.

**Host.** The submitted URL points to the direct Claude API. On Claude Platform on AWS, the host is `aws-external-anthropic.$AWS_REGION.api.aws`.

**Authentication.** Replace the bearer token with a signed request. In curl, the signing options are `--aws-sigv4` with the value `"aws:amz:$AWS_REGION:aws-external-anthropic"` and `--user` with the AWS access key ID and secret access key joined by a colon. Anthropic's AWS example also passes the session token in `x-amz-security-token`.

**Anthropic headers.** The endpoint accepts `anthropic-version` (a string), `anthropic-beta` (an array of AnthropicBeta values) and `anthropic-workspace-id` (a string), and it lists all three as optional. Anthropic's AWS example nevertheless sends every one of them, so the revision follows it: version `2026-10-21`, beta `managed-agents-2026-04-01`, and the workspace ID from `$ANTHROPIC_AWS_WORKSPACE_ID`.

Revised command:

```bash
curl https://aws-external-anthropic.$AWS_REGION.api.aws/v1/vaults/$VAULT_ID/archive \
    -X POST \
    -H 'anthropic-version: 2026-10-21' \
    -H 'anthropic-beta: managed-agents-2026-04-01' \
    --aws-sigv4 "aws:amz:$AWS_REGION:aws-external-anthropic" \
    --user "$AWS_ACCESS_KEY_ID:$AWS_SECRET_ACCESS_KEY" \
    -H "x-amz-security-token: $AWS_SESSION_TOKEN" \
    -H "anthropic-workspace-id: $ANTHROPIC_AWS_WORKSPACE_ID"
```